**Our nightly Claude Code analytics job makes way more HTTP calls than I'd like. I never set a page size. Is there a knob for that?**

There is: the optional integer parameter `limit` on the Claude Code Analytics API. When you omit it, each page holds 20 records, which is why your job pages so often. You can raise it as far as 1000 records per page, the maximum.

```bash
curl "https://api.anthropic.com/v1/organizations/usage_report/claude_code?\
starting_at=2025-09-08&\
limit=1000" \
  -H "anthropic-version: 2026-10-21" \
  -H "x-api-key: $ANTHROPIC_ADMIN_KEY"
```

Keep your paging loop even at that size. A day with more than 1000 records still needs further requests, so pass `next_page` back as `page` for as long as `has_more` is `true`.